Unconditional tool-result handling is a common mistake in code that calls Claude on Amazon Bedrock with tools. The code processes tool results after every response and appends them to the message history, without first checking whether Claude asked for a tool. When the user asks something simple such as "What is 1+1?", Claude answers without any tool, so there are no results to send, and the code ends up adding an empty message to the conversation history. Checking the response's stop reason first avoids this.